**Any way to know ahead of time what dimensions Claude will shrink my image to?**

Yes. Anthropic's vision coordinates guide, under "Resize your image before uploading", provides a reference implementation called `resized_size()`. It computes the exact size Claude resizes an image to before padding. An image that already fits within the limits gets its dimensions back unchanged. The Python copy in the Claude Cookbook's zoom tool has this signature:

```python
MAX_EDGE = 2576
MAX_TOKENS = 4784

def resized_size(
    width: int,
    height: int,
    max_edge: int = MAX_EDGE,
    max_tokens: int = MAX_TOKENS,
) -> tuple[int, int]:
    ...
```

`max_edge` is the longest side allowed in pixels, and `max_tokens` is the budget of visual tokens, one per 28×28-pixel patch. The defaults shown suit high-resolution-tier models such as claude-fable-5 and claude-sonnet-5. Use 1568 for both with standard-tier models.